Marisol has just become an owner of her transit agency's Claude for government organization. Before a budget meeting, the director asks her how much money is left to spend, whether anyone has limited the agency's spending, and how many seats the agency has.

The **Billing** page in the organization admin portal is meant for organization owners and covers all three questions. It shows the balance the organization spends from, any spend caps set on the organization, and its seat allocation. The balance belongs to the billing account, the funding pool that pays for one or more organizations in the tenant. Marisol sees that figure only if her organization uses self-managed seat tiers and either manages the account or is the only organization on it. Otherwise the page says why no balance is shown.